If a page that Claude published from a Slack channel needs a revision, you tell Claude what to change. One route is a comment sent to Claude on the page itself, which is open to anyone able to post in that channel. The other is a request in the Slack thread. Either route updates the page, which Claude Tag calls an artifact and hosts on claude.ai.